`skills/rest-api/references/qss.md` is a reference file in the Zoom plugin, a partner-built Claude plugin for planning, building and debugging Zoom integrations, kept in the GitHub repository anthropics/knowledge-work-plugins under `partner-built/zoom-plugin`. The file is an endpoint inventory for the Zoom QSS API, the Zoom product area whose listed operations return QoS summaries. It mirrors the official Zoom API Hub OpenAPI document for QSS, and its HTTP methods and paths are generated from that document's `paths` object.